Data breaches, litigation threats, regulatory inquiries and intellectual property (IP) disputes are examples of developing situations that need immediate legal attention. For cases like these, Anthropic's legal plugin, kept in the anthropics/knowledge-work-plugins repository on GitHub, offers a rapid briefing called the incident brief. It is one of the three modes of the `/brief` skill, and a user starts it by typing `/brief incident [topic]`.